**I'm winding down Terraform management of a Slack workspace and want its Claude Tag settings gone too. How do I do that cleanly?**

Clear first, destroy second. Destroying `anthropic_beta_claude_tag_slack_workspace` leaves the settings in place, so apply an empty settings object before the destroy:

```hcl
settings = {}
```

This clears `enabled`, `instructions`, `model`, `environment_id` and `guest_policy`, and the workspace then inherits them.

Two cautions apply. Clearing `enabled` can turn Claude on or off across the workspace, depending on the stored and inherited values, so check them beforehand. The apply also fails if the workspace stores a restricted runner pool, because it would clear the pool's ID from `environment_id`. Claude Tag is in beta for Claude Enterprise organizations only.